**Glossary: the Go tool runner for the Claude API**

These terms cover `BetaToolRunner`, the beta feature of Anthropic's Go SDK that runs tool use loops automatically.

**`jsonschema` tag.** A struct tag from which the SDK generates a tool's schema, so none is written by hand. The struct below serves as the input type of a tool created with `toolrunner.NewBetaToolFromJSONSchema`.

```go
type GetWeatherInput struct {
    City string `json:"city" jsonschema:"required,description=The city name"`
}
```

**`RunToCompletion()`.** The one-shot entry point. It runs until Claude produces a final response.

**`All()`.** An iterator over each message in the conversation.

**`NextMessage()`.** Step-by-step iteration, for code that advances the run itself.

**Stepping.** Driving the runner with `NextMessage()` or `All()` and reading each message as it comes. This is how code on the runner inspects or validates the conversation.

**`Params`.** A public field on the runner. Code that is stepping the runner can use it to adjust the next request.

**`NewToolRunnerStreaming()`.** The constructor for the streaming variant. Its companion method is `AllStreaming()`.

**`pause_turn`.** A stop reason that leaves the turn unfinished. The runner resumes from it without any code from the developer.

**Cut-off tool call.** A tool call that `max_tokens` interrupted. The runner declines to run it, and that safeguard also needs no code from the developer.